**I'm an admin of one of our Claude organizations, and I can't make a Compliance API key that covers all our organizations anymore. We never signed up for centralized management, so is this a bug?**

It isn't a bug. When Anthropic made centralized management generally available, the Claude changelog stated that admins of individual organizations can no longer create Compliance API keys that work across every organization. The restriction applies even if your company hasn't enrolled, so staying out of centralized management doesn't exempt you. Centralized management places a parent organization above your company's organizations. Once a company enrolls with a Claude Enterprise organization, an owner of that parent organization can create these cross-organization keys.